The Claude Platform Docs cover rate limits and usage tiers for the Claude API, and they are the reference for customers who want to read more on either topic. They serve a different purpose from the Claude Console: the Docs explain rate limits and tiers, while the Console is where a customer views their own tier and current limits.